**Q: What is the "Close" entry in the Claude marketplace?**

Close is a listing in the Claude marketplace that connects Claude to Close CRM, so that Claude can securely access and act on your sales data. Both parts of that description matter: Claude can look at the data held in Close, and it can also take actions there. The connection runs through the Close MCP server, where MCP stands for Model Context Protocol. Reading follows your Close permissions, and writing data is optional and chosen during setup. The listing page offers an "Add to Claude" link.